**`CONNECT tunnel failed, response 403` in Claude Code**

When a request from a command under Claude Code's Bash sandboxing ends in `CONNECT tunnel failed, response 403` or `Connection blocked by network allowlist`, the sandbox has refused a connection to that website or server, called a host. Put the host in `sandbox.network.allowedDomains`. If that doesn't resolve it, ask Claude for the reason the sandbox network proxy gave for the refusal; reasons such as `host is on the deny list` each have a specific fix.